Pressure-testing logic, flagging gaps and pushing back on half-formed ideas turned out to be a large share of how one Miro marketer uses Claude Cowork. She had anticipated a tool for faster drafts, dashboards and briefs, and she confirmed that it delivers those. The unexpected part, in her words, was "how much of the real use is thinking, not producing." The marketer is Kate Hostetler, Miro's Senior Product Marketing Manager, speaking in a customer Q&A with Anthropic.